Two rules bound `budget_tokens`, the field that fixes the thinking budget in Claude API extended thinking (a deprecated setting for earlier models such as `claude-sonnet-4-6`). First, the value is never below 1,024. Second, when interleaved thinking (thinking after tool results) isn't in effect, the value is strictly less than `max_tokens`, so matching numbers are refused. This request fragment satisfies both rules:

```json
{
  "max_tokens": 4096,
  "thinking": {"type": "enabled", "budget_tokens": 2048}
}
```

Breaking either rule produces a 400 `invalid_request_error`.